# `handleRTMSStopped` in the Zoom plugin's manual RTMS example

`handleRTMSStopped` runs on an RTMS stopped webhook in the Zoom plugin's manual WebSocket example (anthropics/knowledge-work-plugins). It looks up the signaling and media WebSockets for the `rtms_stream_id`, closes each, and removes the stream from its connection and session maps. Reconnection after a signaling close is not implemented in the example; a comment leaves it to be added if needed.

```javascript
if (signalingWs) signalingWs.close();
if (mediaWs) mediaWs.close();

signalingConnections.delete(streamId);
mediaConnections.delete(streamId);
activeSessions.delete(streamId);
```